The operations team at an online travel agency keeps a spreadsheet of secrets and their end dates. They have just connected a private bookings server to claude.ai, and the engineer who maintains the sheet asks which new rows to add.

A Claude Enterprise MCP tunnel, the link between claude.ai and a private Model Context Protocol (MCP) server, has four credentials:

* The connect token, which `tunnel-client` uses to open outbound connections to Anthropic.
* The setup token, which `setup` uses to add the certificate authority (CA) to the tunnel.
* The CA, which signs the server certificate.
* The server certificate of the proxy, `mcp-proxy`.

The recommended practice is to plan for expiry by tracking the dates of both the tokens and the certificates. Scheduled runs of `setup` renew the server certificate, and its date still belongs in the spreadsheet.